**Our system uses personal data. If we run an AI impact assessment with aia-generation, that covers the privacy assessment too, correct?**

No. The aia-generation skill in the ai-governance-legal plugin of Anthropic's claude-for-legal repository says an AI impact assessment (AIA) doesn't substitute for a PIA, the privacy impact assessment, and that both should be run when personal data is involved. A PIA asks whether personal data is handled lawfully, while an AIA asks whether the AI system is designed and deployed responsibly. When personal data is in play, Claude is told to flag running this command in parallel, if the privacy-legal plugin is installed:

```
/privacy-legal:pia-generation [system name]
```